**The Apollo `sequence-load` skill: an overview**

Anthropic's GitHub repository anthropics/knowledge-work-plugins includes a partner-built Apollo plugin for Claude Code and Cowork. One of its skills, `sequence-load`, is invoked as `/apollo:sequence-load`. It finds leads that match criteria the user describes and bulk-adds them to an Apollo.io outreach sequence. Enrichment (looking up contact details for each lead), contact creation, deduplication and enrollment all happen in one flow.

That flow is laid out in eight steps. The skill first parses the input, then finds the sequence, gets the email account to send from, and finds matching people. The second half enriches the leads and creates contacts, adds them to the sequence, confirms enrollment and offers next actions.

A checkpoint sits between the search and the enrichment. Enrichment consumes Apollo credits, so before any lead is enriched the skill tells Claude to ask:

> "Add these [N] contacts to [Sequence Name]? This will consume [N] Apollo credits for enrichment."

Claude is instructed to wait for the user's confirmation before proceeding.

Credits come up again once the contacts are enrolled. The skill has Claude show a summary headed "Sequence loaded successfully", with four fields: the sequence name, the number of contacts added, the email address the sequence sends from, and the credits used. Beneath it comes a table of the enrolled contacts, listing each person's name, title, company and email. The user therefore sees an expected credit count before approving and a count of credits used afterward.